**Doesn't Claude already know what happens when it clicks a button?**

*I assumed that if Claude chooses to click something with its computer tools, it knows the outcome. Why would it need to look afterward?*

That assumption doesn't hold. When Claude clicks a button or types text with computer tools, the interface changes, but Claude doesn't inherently know how it changed. The same kind of click might navigate to a new page or open a menu. Unless Claude can see what happened, it can't determine whether the action succeeded, and it can't plan its next move effectively. Letting Claude observe the results of its actions is called environment inspection, and for computer use it relies on screenshots of the new state.